A workshop facilitator asks her developer for a Zoom App button that pushes the next exercise to the screens of all forty attendees. The developer already uses one SDK call to move data between the two halves of the app and considers reusing it.

That call, the Zoom Apps SDK's `postMessage()`, does not do this job. The Zoom plugin's zoom-apps-sdk skill, in Anthropic's knowledge-work-plugins repository, notes that these messages are one-to-one and are not broadcast to all participants. They pass data between a Zoom App's main client instance (`inMainClient`) and its meeting instance (`inMeeting`):

```javascript
await zoomSdk.postMessage({
  payload: JSON.stringify({ type: 'settings', data: settings })
});
```

The developer can keep `postMessage()` for carrying the facilitator's settings from the main client instance into the meeting instance, but it will not deliver the exercise to everyone in the meeting.